**Reading the agent's thinking, tool calls and text from the stream**

When the research agent hosted in the "Hosting your agent" cookbook thinks, calls a tool such as `WebSearch` or writes an answer, the block shows up in the `content` array of a streamed event. Next to it sit `model`, `parent_tool_use_id` and `error`, plus a `usage` object with counts like `input_tokens`, `output_tokens`, `cache_creation_input_tokens` and `cache_read_input_tokens`. A client can recognize these Python Claude Agent SDK messages by the field `"type": "AssistantMessage"`.